**Q: I assumed a Zoom `write` scope would cover any change, so creating, editing and removing. Is that how the CRC and address book scopes work?**

No. In the granular scopes reference of the Zoom plugin (part of Anthropic's knowledge-work-plugins repository), the Conference Room Connector (CRC) and Contact Center address book scopes give each kind of endpoint its own action. `write` goes with Create endpoints only. Update endpoints use `update`, Delete endpoints use `delete`, and both Get and List endpoints use `read`. Managed rooms show the pattern: creating one is listed with `crc:write:room:admin`, updating one with `crc:update:room:admin`, and deleting one with `crc:delete:room:admin`, each also listed in a `:master` form.